A backend developer at a ticketing company tries to reach the second batch of agent sessions by sending `page=2`, the way his company's own services count pages. He also wonders how users will step back to the batch they just left.

List Sessions (`GET /v1/sessions`) in the Claude API's Managed Agents beta paginates with cursors. The `page` query parameter is a string that takes an opaque pagination cursor from a previous response. To move forward he passes that response's `next_page` value, and to navigate backward he passes its `prev_page` value:

```bash
curl -G https://api.anthropic.com/v1/sessions \
    --data-urlencode 'page=page_MjAyNS0wNS0xNFQwMDowMDowMFo=' \
    -H 'anthropic-version: 2026-10-21' \
    -H 'anthropic-beta: managed-agents-2026-04-01' \
    -H "Authorization: Bearer $ANTHROPIC_API_KEY"
```

Both directions have an end marker. `next_page` is null when no more results exist, and `prev_page` is null on the first page.